**SuperLawyer: a Korean law plugin for Claude**

SuperLawyer is a plugin listed in the Claude marketplace and built by Law&Company, whose Korean name is 로앤컴퍼니. It brings SuperLawyer's expertise in Korean law into Claude conversations. The marketplace listing summarizes its purpose in one line: "Answer Korean law questions, analyze case documents, and browse your cases". A SuperLawyer account is required to use it. The listing describes the plugin in both English and Korean, and in Korean the product is called 슈퍼로이어.

The work is done by the SuperLawyer MCP server. According to the listing, the server answers questions on two bodies of material, Korean statutes and Korean case law, and it cites the sources for its answers. The listing describes the range of those answers as follows:

- the provisions that apply to an issue, together with their interpretation
- precedents similar to the matter at hand, from the Supreme Court and from lower courts
- counterarguments to the claims of an opposing party

Beyond questions of law, the server also works with a user's own material. SuperLawyer users have case knowledge bases, which are the collections of documents stored for each case. The listing says that the MCP server supports analysis over the documents in those knowledge bases, and it gives three examples: case records, documentary evidence and briefs. The plugin therefore covers both published law, meaning statutes and precedents, and the documents that belong to a particular case.